Hana, a site reliability engineer at a language school, wants her monitoring to show how close the Zoom integration is to being refused, without waiting for failures.

The information comes back with each call. The Zoom plugin's rate limiting guide, in Anthropic's knowledge-work-plugins repository, says every Zoom API response includes rate limit information in headers. `X-RateLimit-Category` is `Light`, `Medium`, `Heavy` or `Resource-intensive`. `X-RateLimit-Type` is `QPS` for a per-second limit or `Daily-limit`. `X-RateLimit-Limit` gives the max requests in the current window, and `X-RateLimit-Remaining` gives the requests remaining. The guide's example of a normal response is:

```
X-RateLimit-Category: Medium
X-RateLimit-Type: QPS
X-RateLimit-Limit: 60
X-RateLimit-Remaining: 55
```

Here 55 of 60 Medium requests remain in a per-second window. Hana can log these four values and chart remaining against limit for each category.